**Decision guide: matching a task to a part of the Vaadin plugin**

A developer building a Vaadin application can use the Vaadin plugin from the Claude plugin marketplace. The questions below map common situations to the capabilities that the plugin's listing names.

**Is the need for information about Vaadin?** The plugin offers two kinds of lookup. One covers current Vaadin documentation and the other covers the Java API.

**Is the question whether an add-on exists?** Add-on search is the relevant capability, and it searches Vaadin Directory.

**Is the application just starting?** The plugin includes a skill for project setup.

**Does the work concern appearance?** Two skills apply here. One is for Aura theming and the other is for visual design.

**Are forms being arranged?** Form layouts have a skill of their own.

**Does the user interface need tests?** The plugin has a skill for browserless UI tests, which test the interface without a browser.

**Might existing code be doing something that Vaadin already provides?** A review skill addresses this case. It reviews code for workarounds in places where Vaadin already has an API.

The first two answers point to lookups and search. The remaining five point to skills, and between them they cover six: project setup, Aura theming, visual design, form layouts, browserless UI tests, and the review of code for workarounds.